Uploading a `Buffer` or `Uint8Array` to the Claude API with the Anthropic TypeScript SDK starts by wrapping the bytes with a file name and a content type. A Node read stream can be wrapped the same way, with `undefined` in the name position. The wrapper is `toFile`, imported by name from `@anthropic-ai/sdk` and called with `await`.

```typescript
import fs from "node:fs";
import Anthropic, { toFile } from "@anthropic-ai/sdk";

const client = new Anthropic();

await client.files.upload({
  file: await toFile(new Uint8Array([0, 1, 2]), "file", { type: "text/plain" })
});
await client.files.upload({
  file: await toFile(fs.createReadStream("/path/to/file"), undefined, {
    type: "application/json"
  })
});
```